Before adding a fourth login provider, the team behind an online pottery-class platform fills in a compatibility checklist: which specifications apply, and where the provider deviates.

For signing in with Claude, a Beta Service whose behavior can change, the flow and the ID token follow OpenID Connect Core 1.0. The discovery document at `https://identity.anthropic.com/users/.well-known/openid-configuration` follows OpenID Connect Discovery 1.0. There are two known exceptions:

* ID tokens default to the ES256 signing algorithm, whereas OpenID Connect's default is RS256. An app can be switched to RS256 in the Claude Console, and its verifier should accept only the algorithm that the app is set to, except during a switch.
* An app can't require a new sign-in, so a feature that depends on demanding one can't get it from this flow.

Pushed authorization requests (RFC 9126) are optional, so the team can launch without them.